**Finding the expensive model call inside a run**

Some runs of Ingrid's contract-drafting agent use far more tokens than others. The totals tell her that a run was heavy, but not which call to the model caused it, which model answered, or how long it took.

Her agent uses the Claude Agent SDK, so OpenTelemetry traces can answer this per call. The `claude_code.llm_request` span wraps each call to the Claude API, and it carries the model name, the latency and the token counts as attributes. Each one is a child of the `claude_code.interaction` span for its turn, so Ingrid can open a heavy turn and compare its requests.

To receive the spans, she sets `CLAUDE_CODE_ENABLE_TELEMETRY=1`, `CLAUDE_CODE_ENHANCED_TELEMETRY_BETA=1` and `OTEL_TRACES_EXPORTER=otlp`, and points `OTEL_EXPORTER_OTLP_ENDPOINT` at her collector. Tracing is a beta feature, and its span names and attributes may change between releases.